**Q: How big is the Zoom Meetings API, roughly? I'm trying to get a sense of where most of the endpoints are before I dig in.**

The Meetings inventory in the partner-built Zoom plugin (in Anthropic's anthropics/knowledge-work-plugins repository) covers 183 endpoint operations, 128 path templates and 19 tags. A tag is a named group of endpoints, and one path template can carry several operations, such as a GET and a DELETE on the same path. Webinars is the largest tag with 53 operations. Reports follows with 23 and Cloud Recording with 17. Devices and Meetings each have 13 operations, and Invitation & Registration has 10. The other 13 tags each have eight operations or fewer.